A podcast tool sends whole episode transcripts to Claude for show notes. Its author guesses each request's size by dividing the character count by a fixed number, and she has no record of how close the guess was. She wants a figure before sending and a real figure afterward.

Claude Platform provides both. The token counting API estimates a request's tokens before the request is sent, so she can check a long transcript against the model's context window, which is the text Claude can reference while responding, including the response itself. After the call, every Claude API response reports what the request consumed in its `usage` field.

She can replace the character arithmetic with a token counting call ahead of each upload, then log `usage` from each response to record actual consumption.